Optiver opened agentic AI tools, including Claude, to every employee, extending access beyond engineering. Within the trading firm, AI champions help colleagues find uses for the tools and build skills. Michael Lepa, Head of Technology Ecosystem and Innovation at Optiver, said of the change: "It allowed people to adopt the same tooling that developers were using."